Three places hold the cumulative totals for a Claude Managed Agents session, and one tempting place does not. A child thread's stream is the wrong spot, as it never carries the usage snapshot. The session stream (`GET /v1/sessions/{id}/events/stream`) and the events list (`GET /v1/sessions/{id}/events`) both contain it as the `session.usage` event. The third place is the session object, where identical totals sit in the `usage` field.